A mod is one of the parts of a Claude plugin that run code. It executes inside Claude Code, and it can change both what Claude Code does and what Claude Code shows. This sets it apart from a plugin's skills and commands, which are instructions that Claude follows. Because a mod is running code, deciding whether to trust it belongs before adding the plugin.